An assistant superintendent wants to limit which outside tools staff can link to Claude, and she needs a way to review a staff member's conversations. A district Claude for Teachers organization, which is a Claude Enterprise organization owned by the district, provides both kinds of control.

District admins choose the features, models, and connectors that teachers may use, and they can manage members and roles. That handles her first concern.

Access to content goes through the Compliance API. The district's primary owner can turn it on and then use it to read or delete the chats, files, and projects of any member. Teachers who join through district sign-in should understand that their work in the organization can be reached this way.